**I'm our Microsoft Entra Global Administrator and I already use Claude. Do I have to approve the Microsoft 365 connector for each employee one by one?**

One approval covers the tenant, and because you have a Claude account you can give it during the ordinary connection flow. Find Microsoft 365 among Claude's connectors and click "Connect." Choose "Work or school account" if the question comes up, then authenticate with your Microsoft 365 credentials. When the requested permissions appear, review them, check the box that grants access on behalf of the whole organization, and accept.

Colleagues in the same Entra tenant never see that consent prompt afterward. They follow the standard connection steps, authenticate, and start using the integration. On Team and Enterprise plans, a Claude organization owner must also have enabled the connector.